Tomasz, an architect, cleared out his inbox and deleted the emailed bill for his Claude Ultra plan. His firm reimburses software costs only when he submits the invoice, and the expense deadline is tomorrow.

He doesn't need the email. Any invoice for a Claude Pro, Max, or Ultra plan purchased on the web can be opened from the Claude account itself:

1. Go to Settings > Billing, at claude.ai/settings/billing.
2. Find the Invoices section.
3. Click "View" next to the invoice to open.

Tomasz bought his plan on the web, so these steps get him the invoice for his expense claim. Had he subscribed through Claude for iOS or Claude for Android, Anthropic would not have issued an invoice, and his receipt would be in his Apple App Store or Google Play account.